Two newlyweds are saving for a down payment. One of them wants to check the big picture from a chat with Claude: what accounts she has, what comes in each month, and whether her overall position is improving. She tracks her finances in Copilot Money, a personal finance app whose connector for Claude lists six tools for accounts, income, goals and net worth:

```
get-accounts
get-account-balance-history
get-account-performance
get-monthly-income
get-goals
get-networth-history
```

Three of the names concern accounts, and one each concerns monthly income, goals, and net worth history. Once the connector is connected, she asks her question in ordinary words; how net worth is trending is one of Copilot Money's own example questions. The connector is currently read-only, so it views this data and cannot change transactions, categories, or budgets.